**A custom check goes quiet in remote sessions**

Hassan's team runs a third-party deployment of Claude Desktop. He had wired a check that calls a company-managed tool server on each developer's computer. After an update, the check stopped running in sessions on remote machines.

His check was an `mcp_tool` hook calling a server from `managedMcpServers`. For third-party deployments, v6.6395.0 (2026-11-17) changed SSH sessions to skip an `mcp_tool` hook that calls such a server on the person's computer. The action then gets only the usual permission check.

To keep the hook, Hassan sets the tool's exact name to `allow` in that server's `toolPolicy`. This carries a trade-off: Cowork and Chat then stop asking for that tool. He has to weigh the hook in SSH sessions against losing the prompt in Cowork and Chat before he edits the policy.